**What controls chat access for a "Custom" role member in Claude Enterprise**

Whether a member with the role "Custom" can use chat is decided by a setting inside custom roles, and this holds on any plan. That setting is the "chat" capability. Admins of Claude Enterprise organizations should not confuse it with a similarly worded label that describes a kind of seat on legacy dual-seat plans, namely the "Chat + Claude Code" seat type.